An agent sends its next message with `"thread": {"type": "continue", "previous_message_id": "<previous id>"}` and the Claude Messages API answers with a 404. The fix is to start over from your own records: submit the whole conversation, new messages included, as a fresh create request that again carries `system` and `tools`, and take its response `id` as the point to continue from. This procedure is called a replay, and the error code that calls for it in message threads (beta) is `thread_not_found`.